Mei runs an ordering tool for a catering company where every employee signs in. One colleague pasted a chat excerpt containing an order's identifier into a team thread, and another colleague found that the identifier alone let him add items to that order.

Her Model Context Protocol (MCP) server is treating a state handle, the server-minted string that names cross-call state, as a password. SEP-2567 (created 2026-03-11, status Final) advises that where authentication exists, possessing a handle is not authorization. Handles end up in chat logs, copy-paste buffers and subagent prompts, so the server should validate the pair `(handle, auth_context)` on every call. For Mei, that means each `add_item` and `checkout` request checks the `basket_id` against the credentials on that request, not only at creation time. The advice is non-normative. Unauthenticated servers get different advice, since their handles are necessarily bearer tokens.